**`--system-prompt` and `--append-system-prompt` in the Claude Code Base Action**

`--system-prompt` and `--append-system-prompt` are two Claude Code CLI flags that the Claude Code Base Action (anthropics/claude-code-base-action) receives through its `claude_args` input. The first sets a custom system prompt. The second appends text to the default system prompt. Each is followed by a quoted string. The README's custom prompt example is:

```yaml
with:
  prompt: "Build a REST API"
  claude_args: |
    --system-prompt "You are a senior backend engineer. Focus on security, performance, and maintainability."
    --allowedTools "Bash(git:*),Read,Glob,Grep"
  anthropic_api_key: ${{ secrets.ANTHROPIC_API_KEY }}
```